**Q: Am I right that I can just ask Claude for a trial balance in ordinary words when I use the Intuit Accountant Suite connector?**

Yes. The Intuit Accountant Suite connector, which works on QuickBooks client books, takes report requests in plain language. A trial balance is one of the reports you can ask for. The others named in its Claude marketplace listing are a profit and loss, a balance sheet, a cash flow, a general ledger, and A/R and A/P aging reports, meaning accounts receivable and accounts payable aging. Beyond those standard reports, you can ask Claude to break down sales by customer or by product, or to create custom reports.